An astronomy club's stargazing planner on Claude Opus 5.6 never touches what users typed, but it tidies Claude's own earlier replies and moves old instruction messages around. The developer assumed only user text mattered, yet requests now come back with a 400 error.

Claude Opus 5.6 has preserved thinking, so the Claude API runs a prefix check on each thinking block sent back. The prefix is `system`, `tools`, and every earlier message. A message's role makes no difference: changing, inserting, moving, or deleting any earlier message counts as a change. Editing text that sits before a thinking block inside that block's own message counts too, as does altering a single word of a tool description.

The planner should send each assistant turn back exactly as the API returned it, keep `system` and `tools` fixed, and put updates in a new message at the end.